Some teams were already running agent tool execution in environments they configure themselves by the time Anthropic published its recap of Code w/ Claude London on May 26, 2026. They were doing so through self-hosted sandboxes, the public beta capability of Claude Managed Agents. The teams that Anthropic named as examples were Amplitude, Clay and Rogo.